# Questions and answers: Claude Code in VS Code, version 2.1.349

These answers cover changes to Claude Code in VS Code that shipped in version 2.1.349 on December 16, 2026.

**Can the chat use the whole width of the panel?**
Yes, in the new look. The release gave the `claudeCode.transcriptWidth` setting a `full` option that let the chat fill the panel:

```json
{
  "claudeCode.transcriptWidth": "full"
}
```

**Does that setting affect plans?**
It does. The plan tab was changed to follow `claudeCode.transcriptWidth` in the new look, which allowed plans to be wider than before.

**Why did Claude act in the browser without asking me?**
When Claude in Chrome was enabled by default, 2.1.349 made it follow the session's permission mode, the setting that governs when Claude asks before acting. In auto mode and bypass mode, Claude stopped asking before browser actions.

**What is the notice about `CLAUDE.md`?**
The release added a one-time notice for a particular configuration: the `CLAUDE_CONFIG_DIR` variable is set, and as a result `~/.claude/CLAUDE.md` no longer loads. Since it shows only once, read it when it appears.

**Why did prompt suggestions become rare while I was away?**
This was deliberate. After 8 turns in a row that were started by background tasks, suggestions were made to appear less often, which saved usage until you came back. The same change applied to cloud sessions and the desktop app.